**Which of these strings is the Linear key?**

Aisha, an operations coordinator, is finishing a setup that a teammate started before going on leave. The aim is for Claude to file Linear tickets from team threads. The handover note holds three long strings for different tools, and none of them is labelled.

The prefix helps her pick. Claude Tag's Linear connector uses a Linear personal API key, and that key starts with `lin_api_`:

```text
lin_api_...
```

A string with any other beginning is not the key that this connector expects. The prefix only identifies the type of key, so Aisha should also confirm that it was created from a dedicated Linear seat for Claude and scoped to specific Linear teams. The key goes into the **Claude's API key** field of the Linear connect form under **Organization settings > Claude Tag > Claude's connectors**.